**I'm pretty new to prediction markets, and I keep seeing the same address pop up on huge trades. If I connect Polywhaler to Claude, what can I actually learn about whoever that is?**

The Polywhaler plugin for Claude gives four kinds of information about wallets: the trader's record, their open and closed positions, their score history, and clusters. A cluster is a group of wallets that appear to be one trader, which helps when someone seems to spread activity across several addresses. Note the word "appear" in Polywhaler's description of clusters. Polywhaler also says that its trade and Smart Money scores are algorithmic estimates from public trading activity. They are not findings about any person, and they are not financial advice.